# How to delete a Claude Code background session that has unpushed commits

Claude Code won't delete a background session whose worktree contains commits it can't confirm are saved somewhere else. The command `claude rm` keeps the session and explains what to do:

```text
kept 7c5dcf5d — its worktree is still at “/home/you/project/.claude/worktrees/fix-login”
  2 unpushed commits on “claude/fix-login”: a1b2c3d “Fix login flow” and 1 more. They exist on no remote, so deleting the worktree would lose them.
  push them and run 'claude rm 7c5dcf5d' again, or discard the worktree and its commits: claude rm 7c5dcf5d --discard-unpushed a1b2c3d000000000000000000000000000000000@0123456789abcdef0123456789abcdef
```

The second line becomes `The worktree has unpushed commits` when Claude Code can't summarize them. In agent view, where each session is a row, you see `not removed` with the same reason.

## To keep the commits

1. Push them.
2. Confirm that the push put them on a remote-tracking branch, here `origin/claude/fix-login`.
3. Run `claude rm 7c5dcf5d` again.

## To throw the commits away

Use this route only when the message offers to discard them.

1. Make sure you need nothing from the worktree, the commits or any uncommitted changes.
2. Take the step the message gives. In agent view, that is pressing `Ctrl+X` twice on the session's row. In the shell, it is the `claude rm <id> --discard-unpushed <commit>@<worktree-id>` command that `claude rm` printed.
3. If Claude Code refuses once more, follow the new message.

## When another session records the same worktree

The message may say that another finished session also records this worktree. A second delete doesn't discard it in that case. Push the commits first, then try deleting the session again.